**Shell command timeouts in Claude Code**

The result of a shell command that reaches its timeout was improved in Claude Code 2.1.311 (October 26, 2026). From that release, the result began including the output that the command had produced so far. It also started stating that the command is still running in the background, so the timeout result does not read as though the command had ended.